**Q: I'm reviewing the `docker-memory/` demo for Claude Managed Agents. My understanding is that the containers never see the environment key. Correct?**

Correct. In the `docker-memory/` self-hosted demo in Anthropic's claude-quickstarts repository, the environment key (the credential that the host uses to poll the self-hosted environment's work queue) never enters a container. Each container authenticates with a per-session token instead, so a session cannot reach another session's work or memories. This is a real difference from the baseline `docker/` demo, where the environment key goes inside every container and an agent can read it from its container's environment.